**Limited time to improve one Claude prompt for incident summaries. Polish the style description or add a sample?**

Add the sample. Anthropic's prompting advice for consistent output is to provide examples of the output you want, because an example is more effective than abstract instructions. A line such as "keep it structured and brief" is abstract, while a sample shows the actual tags and their order. For incident summaries, you could paste something like this into the prompt:

```text
Output following this example format:

<incident>
  <name>Sample outage</name>
  <overview>A 50-word summary.</overview>
  <followups>- Bullet points</followups>
</incident>
```

One exception applies. If you need JSON that follows a schema, use structured outputs instead of prompting techniques, unless you need more flexibility than a schema allows.